The `retrieve` method for Bundle repositories in the Python SDK returns a Claude Tag Bundle's write access list and read-only list in one request:

```python
import anthropic

client = anthropic.Anthropic()

result = client.beta.organization.claude_tag.bundles.repositories.retrieve(
    "capp_011CZkZjLP1cWxj5EtMmdgbq"
)
```

Its result is not a full audit of the Bundle's reach on GitHub. Certain access, such as access to a personal account's repositories, shows up in neither list. The call belongs to the Claude Tag API, which is in beta and limited to Claude Enterprise organizations.